**Q: I've worked with FHIR for a while, but I still blank on this pair. What's the difference between the two search parameters that pull related resources into the results?**

They differ in the direction of the reference. According to the pagination reference in the fhir-developer skill of Anthropic's Claude for Healthcare plugin, `_include` includes referenced resources, meaning those that the search results point to. `_revinclude` goes the other way and includes resources that reference the searched resource. The examples given for the two modifiers use the same value:

```
_include=Observation:patient
_revinclude=Observation:patient
```

Because `Observation:patient` is identical in both, the parameter name alone determines whether you get the resources being referenced or the resources doing the referencing.